**Q: What does an older MCP server actually do when it gets a method it doesn't know before the handshake? I'm building test fixtures for my stdio client.**

It varies by implementation. Legacy MCP servers, the ones that require an `initialize` handshake, commonly answer an unknown pre-`initialize` request with JSON-RPC error `-32601` or `-32602`. Those codes are common but not guaranteed: the error is implementation-defined, and some servers send no response at all. Your fixtures for the `server/discover` probe could therefore cover both codes, a different error and a silent server. Under specification 2026-07-28, a client supporting both modern and legacy versions falls back to `initialize` in each case, and it MUST NOT tie that fallback to one code.